**Questions and answers: the requests that follow a model takeover**

The answers below apply to Resumable Messages, a beta feature of the Claude API that is also in beta on Amazon Bedrock, Claude Platform on AWS, Claude Models on Google Cloud and Microsoft Foundry. On Amazon Bedrock it is not available in AWS GovCloud, and `bedrock-runtime` supports it through InvokeModel only. A takeover means that another model continues a turn that Claude refused, after a retry with the resumption token or a server-side fallback. The other model's output follows a `fallback` block.

*Why does the closing paragraph of the refused output appear a second time?*

No tool result came after that paragraph. The model taking over begins such text again once the `fallback` block has passed. Only refused text with a tool result after it is shown to that model.

*Which of the two versions should the user read?*

The later one. Take the earlier copy off the screen.

*Can the earlier copy be stripped from the conversation history too?*

No. The removal is a display change only, and the block stays in `messages`. A writing tool, for example, would replace the abandoned paragraph in its editor pane while its next request still carries that paragraph as a complete block, unchanged.

*The turn has ended. Is the beta header still needed for the user's next message?*

Yes. Later requests after a fallback keep the `resumption-2026-10-08` beta header. A client that adds the header only to the retry request has to be changed so that subsequent requests carry it as well.

*Does text restart this way if the retry omits the refused turn's blocks?*

That is a different path. When `messages` has none of the turn's complete blocks, the other model starts the turn again, server tools can run again, and the application discards those blocks.